**Example `prompts/get` request (MCP 2026-07-28)**

This `prompts/get` request asks a Model Context Protocol (MCP) server for the prompt named `code_review` under specification version 2026-07-28. Its `_meta` object states the protocol version, identifies the client as `ExampleClient` version `1.0.0`, and gives an empty capabilities object. The `arguments` map supplies one templating argument, `code`, whose value is a short Python function written as a string.

```json
{
  "jsonrpc": "2.0",
  "id": "get-prompt-example",
  "method": "prompts/get",
  "params": {
    "_meta": {
      "io.modelcontextprotocol/protocolVersion": "2026-07-28",
      "io.modelcontextprotocol/clientInfo": {
        "name": "ExampleClient",
        "version": "1.0.0"
      },
      "io.modelcontextprotocol/clientCapabilities": {}
    },
    "name": "code_review",
    "arguments": {
      "code": "def hello():\n    print('world')"
    }
  }
}
```